Darius keeps agent transcripts in an external database so that any worker in his fleet can pick up a conversation. When the database is overloaded, a resuming worker waits a full minute before giving up, and he wants it to fail sooner so his scheduler can retry elsewhere.

In the TypeScript Agent SDK, `sessionStore` mirrors session transcripts to an external backend so another host can resume them. The alpha option `loadTimeoutMs` sets the timeout, in milliseconds, for each `sessionStore.load()` and `sessionStore.listSubkeys()` call during resume materialization. Its default is `60000`. If the adapter doesn't settle within the window, the query fails instead of hanging.

```typescript
const options = {
  resume: sessionId,
  sessionStore: myStore,
  loadTimeoutMs: 10000,
};
```

Here `myStore` is his own `SessionStore` adapter, and the object goes to `query()`. The limit applies per call. When `sessionStore` is not set, the SDK ignores `loadTimeoutMs`.